A research software engineer can't find her mod's row above the Claude Code prompt, though two marketplace mods display theirs. She has already written a debug log with `claude --debug` and searched it for `ui.render hook skipped`, `does not validate`, and `past the limits of the band`. None of the three appears.

With an invalid tree and the band's shared limits showing no trace in the log, the cause left to test is another mod that hides her row or draws over it. The method is elimination: she turns off the other mods one at a time and looks at the band after each.

If her row returns when a particular mod is off, that mod is responsible. The fix belongs in its code, so she asks its author to change it.